A backend developer at a university is wrapping a role lookup in a small helper function. He knows which role he wants, yet he is unsure whether its identifier belongs in a query string, a JSON body or the address itself.

For the Claude API's Get RBAC Role endpoint, a beta organization endpoint, the identifier goes in the URL path. The endpoint has one path parameter, `rbac_role_id`, which is a string holding the ID of the RBAC (role-based access control) Role to retrieve. The template is `GET /v1/organizations/rbac_roles/{rbac_role_id}`, so his helper takes one string and appends it after `rbac_roles/`:

```
GET /v1/organizations/rbac_roles/rbac_role_016J8xVtKpDq3Wy9ZmN2hR4s
```

The value is the role's ID and not its display name, such as "Project Editor". His university must also be a Claude Enterprise organization, since the RBAC Roles API is limited to those.